# Code review: an unattended MCP Inspector CLI script

The submitted script checks a local server and a remote one from a job that has no terminal (TTY):

```bash
mcp-inspector --cli node build/index.js -- --config /etc/myserver.conf --verbose
mcp-inspector --cli --server-url https://api.example.com/mcp --transport http --method tools/list
```

**Line 1 has the separator backwards.** This ordering suits the web and TUI clients. In the CLI, arguments before `--` form the target and arguments after it are Inspector options, so `--config` never reaches the server. Deleting `--` would not help, because the target would then stop at the first argument that starts with a dash. Move the server's flags ahead of the separator.

**State the browser behavior.** `MCP_AUTO_OPEN_ENABLED` governs auto-open. Unset, the CLI opens a browser only on a TTY. The value `false` never opens one. The value `true` forces auto-open and allows interactive OAuth without a TTY, which this unattended job does not want.

**Keep escape codes out of the log.** Any non-empty `NO_COLOR` removes ANSI styling from the sign-in prompt that the CLI writes to stderr.

The revised script is:

```bash
export MCP_AUTO_OPEN_ENABLED=false
export NO_COLOR=1
mcp-inspector --cli node build/index.js --config /etc/myserver.conf --verbose -- --method tools/list
mcp-inspector --cli --server-url https://api.example.com/mcp --transport http --method tools/list
```

**A note for later edits.** The flags that control how an invocation runs are `--connect-timeout`, `--format`, `-q` / `--quiet`, `--output`, `--output-format`, `--app-info`, `--advertise-apps`, `--strict`, `--verify`, `--require-digests` and `--completion <shell>`, the last taking `bash`, `zsh` or `fish`. All of them are CLI-only, so `--cli` must stay. On the local-server line they are Inspector options and go after `--`.